**Why "the same data" isn't always the same prompt**

Two servers behind a bicycle-parts shop both insert the compatibility catalog into their Claude API requests as JSON. The data is equal on both, but one server writes `"brand"` before `"size"` and the other writes them the opposite way. Requests from one never reuse what the other stored.

Prompt caching compares bytes rather than meaning. The cache key is derived from the exact bytes of the rendered prompt up to each `cache_control` breakpoint, the marker that ends a cached portion. If a single byte differs at position N, every breakpoint at a position >= N is invalidated. A reordered JSON key is enough, and so is a timestamp or a different tool in the list.

Both servers need to emit the catalog byte for byte identically, with keys in one fixed order. Breakpoints placed before the difference are outside the invalidated range.